A continuous integration (CI) pipeline can fail without raising an alarm when the filter that decides which tests to skip matches more than it should. In one invented incident, such a skip-filter over-matched after a refactor, a change that should have failed unit tests merged green, and no alert fired. Reverting the filter was the fix, and the count recovered. This scenario is the plot of INC-2031, a fictional thread that serves as a test fixture in the On-Call Kit, published on GitHub as anthropics/oncall-kit.